**`after_id`, `before_id` and `limit` on List Models**

These three optional query parameters control pagination on the Claude API's beta List Models endpoint, `GET /v1/models`. `after_id` takes an object ID as a cursor and returns the page immediately after that object, while `before_id` returns the page immediately before it. `limit` sets the number of items per page. Its default is `20`, and it accepts values from `1` to `1000`.

```bash
curl "https://api.anthropic.com/v1/models?limit=100" \
    -H 'anthropic-version: 2026-10-21' \
    -H "Authorization: Bearer $ANTHROPIC_API_KEY"
```